A parcel-shipping startup's developer portal has a Q&A box, and one automated test keeps failing. It expects the quoted evidence to say nothing beyond the sentence it supports. The answer explains where the startup's API key goes, yet the quote also lists the startup's rate limits.

This is expected with search result citations in the Messages API. The portal sends its docs to `claude-opus-5-6` as `search_result` blocks with citations enabled, and one text block covers both authentication and rate limits. A citation's `cited_text` field returns the whole cited slice of the `content` array, because Claude cites complete blocks. The field can therefore contain material the cited sentence never used, such as those rate limits.

The test should compare `cited_text` with the blocks between `start_block_index` and the exclusive `end_block_index`. For narrower quotes, authentication and rate limits should go in separate text blocks.